# Questions after your first Claude Agent SDK run

*These answers assume you ran the quickstart agent, in Python or TypeScript, that fixes crash bugs in `utils.py`.*

**Do I need a new agent for each task?**
No. Keep the script and swap the `prompt` you pass to `query`. Asking it to "Add type hints to all functions in utils.py" or "Add docstrings to all functions in utils.py" works with the same setup, as does "Create a README.md documenting the functions in utils.py".

**Can it execute the code it writes?**
Yes, with the `Bash` tool enabled, which runs terminal commands. A good trial prompt is "Write unit tests for utils.py, run them, and fix any failures".

**Which tools fit an agent that should change files and nothing more?**
`Read`, `Edit` and `Glob` let it analyze and modify code. Pass them as the `tools` option to limit the built-in tools to those three. Listing them in `allowedTools` (`allowed_tools` in Python) merely pre-approves them, leaving others callable subject to the permission mode.

**How do I go beyond built-in tools and a single request?**
MCP servers connect the agent to databases, browsers, APIs and other external systems. Sessions maintain context over multiple turns. Hooks run custom code before or after tool calls. Permissions control what the agent can do and when approval is needed.

**Where can the agent run?**
Deployment targets include Docker, cloud and CI/CD.

**Is there finished code to read?**
The GitHub repository https://github.com/anthropics/claude-agent-sdk-demos holds complete example agents, including a research agent and an email assistant.